To show what was said in earlier meetings, what was recently emailed and where the financial plan stands, a client review prep document needs notes, mail and a plan snapshot. In the Claude for Financial Advisors plugin, notes come from the meeting-intelligence tool Zocks or the CRM, correspondence from Gmail or Outlook, and the household's plan snapshot from MoneyGuide. Meeting topics are researched in a connected research platform such as Capital Group. Anthropic's `pre-meeting` skill is the one that collects all of this.